The README of clangd-lsp, the Claude Code plugin that provides the C/C++ language server clangd, describes a macOS installation through Homebrew. It installs the `llvm` package and then, in a comment, gives the line that adds the package's `bin` directory to PATH:

```bash
brew install llvm
# Add to PATH: export PATH="/opt/homebrew/opt/llvm/bin:$PATH"
```

The directory being added is `/opt/homebrew/opt/llvm/bin`, and it is placed ahead of the existing PATH entries.